**Q: Amazon Bedrock is something we'd have to install and operate ourselves to run Claude, right?**

No. Anthropic's financial services guide to building autonomous AI agents describes Amazon Bedrock as AWS's fully managed service, one that delivers enterprise-grade security, privacy and responsible AI capabilities. According to the guide, deploying Claude, Anthropic's family of AI models, through Bedrock eliminates the infrastructure complexity that typically slows innovation. It adds that Bedrock provides the governance controls and compliance frameworks that financial services require. So the guide's case for Bedrock has two parts: less infrastructure for the institution to manage, and the controls that a financial firm needs.